`anthropic.Anthropic()` constructs the client in the Anthropic Python SDK, and each other SDK language has its own equivalent for reaching Claude Platform. TypeScript writes `new Anthropic()` and C# writes `new AnthropicClient()`. Go calls the function `anthropic.NewClient()`, while Java calls `AnthropicOkHttpClient.fromEnv()`. PHP imports `Anthropic\Client` and writes `new Client()`, and Ruby writes `Anthropic::Client.new`. The resulting object is the one used to create messages.